**Why a workflow agent failed at the limit instead of waiting**

An agent in a Claude Code dynamic workflow (a script running many subagents) fails on hitting a usage limit if the run lives in a background session, a Remote Control session, an agent team teammate session, or non-interactive mode through `claude -p` or the Agent SDK. It also fails unless you're signed in with a claude.ai subscription that has no usage-based billing. Two kinds of session can qualify for the usage-limit pause: interactive terminal sessions and local sessions that you started in the Desktop Code tab.